Risk detection's first check, in self-hosted Claude Managed Agents, has a scope of its own: it covers sessions from the last 28 days. A check is a run in which agent sessions are reviewed through calls to Claude Haiku 5.5. A session from three weeks ago falls inside this window, while one from six weeks ago falls outside it. The daily checks that follow use a different rule and review only new and changed sessions since the last check.